Design, data characteristics, testing, change logs and instructions for use all have to be recorded for a high-risk AI system, and the record must be kept up over the whole lifecycle. This is the technical documentation requirement that follows a "high-risk" classification under the EU AI Act. Anthropic's Enterprise AI Transformation Guide for Life Sciences describes it for organizations operating in Europe or serving European patients.